**Q: My images and PDFs are already hosted online. Right now I download each one and base64-encode it before sending it to Claude, which I thought was mandatory. Is it?**

Not since February 27, 2025. On that date, the Claude Messages API added URL source blocks for images and PDFs. A URL source block references the file directly by its URL, so the request doesn't have to carry the file's contents as base64-encoded text.

For files like yours that already have a web address, you can reference the URL in the message instead of encoding the file first. The option covers both of your file types: images, under Claude's vision feature, and PDFs, under PDF support.